Under the MCP connector (beta, Claude Messages API), a connected Model Context Protocol (MCP) server's tools are not called for general knowledge questions about that service. Take a Notion server and a supported model such as `claude-opus-4-8`. The question "how do Notion databases work?" is answered directly, with no tool involved. The question "what's in my Projects database?" triggers the tool.